Evidence-based personas begin with clusters of participants who share behaviors, goals and contexts. A researcher then works out which dimensions tell the clusters apart (company size, technical skill, usage frequency and primary use case are examples), writes one profile per cluster, and finally asks whether quantitative data can size each persona segment. Those four steps keep personas grounded in research data instead of imagination, and they make up the persona-building method in synthesize-research, a skill that Anthropic includes in its product-management plugin.